Dolly, an education platform for UK teachers, uses Claude's vision features to convert handwritten student work into digital text. The conversion preserves the original formatting, spelling errors and grammar mistakes instead of cleaning them up. As a result, Dolly CTO Owen Morgan said, "Teachers get accurate digital copies of physical assignments." Anthropic's Dolly case study describes this use without naming a Claude model version.